An auditor whose key covers all of a parent organization's linked organizations may need a Plugin from one child organization rather than from the organization where the key was created. If the key has the `read:org_audit` or `read:compliance_org_data` scope, the Claude API's Get Plugin endpoint allows this for Claude Enterprise organizations. The child is identified by its UUID or by its ID starting with `org_`, passed in the `organization_id` query parameter:

```
GET /v1/organizations/plugins/{plugin_id}?organization_id=<UUID or org_-prefixed ID>
```